A masked credential file in Claude Code's sandbox normally has all of its content replaced by a single placeholder, called a sentinel, unless the entry narrows what gets masked. A tool that must still parse the file needs the surrounding text intact. A regular expression handles this on Linux and WSL2: it must contain one capturing group or more, and only what group 1 captures in each match is hidden. With `oauth_token:\\s*(\\S+)` as the JSON string, just the token value changes. The pattern goes in the `extract` field of a `mask` entry in `sandbox.credentials.files`.